**CloudFormation accepted my `OrganizationId` format, so it must be correct, right? I'm also unsure whether `acme.efs-data` is a valid bucket name.**

Passing the format check proves little. The Enterprise Frontier Safeguards (EFS) storage template needs the Anthropic organization id, typed exactly as you were given it, and never your AWS Organizations id. Every assume-role call to the stack's roles requires an external id built from this value, so with any other value Anthropic cannot use the roles.

The bucket name won't work, because it contains a dot. `BucketName` has to match `^[a-z0-9][a-z0-9-]{1,61}[a-z0-9]$`: lower-case letters, digits and hyphens only. `acme-efs-data` fits.